**Why a new workspace can report zero members**

A freshly created workspace in a Claude Console organization can show no members even though some people already belong to it. Organization admins and billing users belong to all workspaces implicitly and are never part of the listing. Anyone else gets in only after being given a workspace role, for example `workspace_user`, `workspace_developer`, or `workspace_admin`. The count comes from the Admin API's `client.beta.organization.workspaces.members.list()` in the Anthropic Python SDK, available from version 1.1.0 to clients with an admin credential.

```python
members = list(client.beta.organization.workspaces.members.list(workspace.id))
print(f"{workspace.name}: {len(members)} explicit member(s)")
```